**Session timeline: following one task budget through a log-analysis job**

This timeline tracks an agent on the Claude API that runs `claude-opus-5-5` with a task budget (beta, header `task-budgets-2026-03-13`). A task budget is an advisory token allowance, and it covers one agentic turn: everything Claude does in response to one user message that has no tool results in it. A turn may span several requests.

**Step 1.** An engineer writes, "Find out why the nightly export fails." The message has no tool results, so turn one begins.

**Step 2.** The model calls a tool, and the client sends back a user message containing a `tool_result` block. This is a second API request, but it is still turn one, because the client is resolving a call that belongs to that turn.

**Step 3.** The client returns another result, and the engineer's extra instruction travels with it:

```json
{
  "role": "user",
  "content": [
    { "type": "tool_result", "tool_use_id": "toolu_01", "content": "<log excerpt>" },
    { "type": "text", "text": "Also check the Dockerfile." }
  ]
}
```

The added text changes nothing. Any message with `tool_result` blocks continues the current turn.

**Step 4.** Server-side compaction summarizes the conversation partway through the work. The budget does not reset, and the tokens that turn one consumed in steps 1 to 3 still count against it.

**Step 5.** With the budget running out, `claude-opus-5-5` ends its turn.

**Step 6.** The engineer sends `{ "role": "user", "content": "Continue." }`. No tool results are present, so turn two starts with a fresh budget. One caveat applies today: the countdown still counts turn one's history for as long as that history remains in the context.